**Troubleshooting webhook-driven workers for Managed Agents self-hosted sandboxes (Python SDK)**

These entries apply to a Claude Managed Agents self-hosted worker that receives a webhook, drains the work queue with a poller and passes claimed items to `handle_item()`. All calls are in the SDK's `client.beta` namespace.

**Webhook deliveries time out while sessions run.** Look for an `await` on the drain inside the HTTP handler. The run of a session outlasts the delivery timeout, so the handler should acknowledge and move the drain to a background task.

**Sessions with memory stores fail at claim time.** The handler call probably lacks the work item's `secret`, which the worker uses to mount those stores. Compare your loop with this one, especially the last argument:

```python
async for work in client.beta.environments.work.poller(
    environment_id=environment_id,
    environment_key=environment_key,
    block_ms=None,
    reclaim_older_than_ms=2000,
    drain=True,
    auto_stop=False,
):
    await client.beta.environments.work.worker(workdir="/workspace").handle_item(
        work_id=work.id,
        environment_id=environment_id,
        session_id=work.data.id,
        environment_key=environment_key,
        work_secret=work.secret,
    )
```

**Deliveries cannot be verified.** Verification happens in `client.beta.webhooks.unwrap(raw.decode(), headers=headers)`, and the client takes its signing key from the `ANTHROPIC_WEBHOOK_SIGNING_KEY` environment variable. Confirm that the variable is set in the process that receives webhooks.

**A drain starts for unrelated events.** After unwrapping, compare `event.data.type` with `"session.status_run_started"` and return early for every other value.